Three rented servers run a ferry operator's timetable link to Claude, an MCP tunnel in Claude Enterprise deployed with Docker Compose. The office's forward proxy decrypts outbound TLS, so the developer rebuilt both tunnel images to trust its certificate authority (CA). She now needs the stack to run her builds instead of the published images.

The switch happens in `.env`. `PROXY_IMAGE` names the rebuilt `tunnel-gateway` image, which runs the setup component and `mcp-proxy`. `TUNNEL_CLIENT_IMAGE` names the rebuilt `tunnel-client` image. Each value is a repository, then `@`, then a digest:

```bash
PROXY_IMAGE=registry.example.corp/tunnel-gateway@<digest>
TUNNEL_CLIENT_IMAGE=registry.example.corp/tunnel-client@<digest>
```

The digests are those of her own images. Had she rebuilt only one image, she would point only that variable at her registry. She also signs in to the registry on all three servers, since each host needs the sign-in.